**Q: I'm new to all this. My Claude Code install stopped with "Failed to fetch version from downloads.claude.ai". I figured my internet must be flaky, but is that always the cause?**

Not always, so read the message through to its end, because that is where Claude Code states the reason. The reason splits your troubleshooting two ways. When it's a certificate error, for example `unable to verify the first certificate`, treat it as a TLS or SSL connection problem. Corporate proxies that inspect TLS traffic can produce that error, and the fix there is to make the install trust your proxy's CA certificate. When the reason is anything other than a certificate error, check your network connectivity and confirm you can reach `downloads.claude.ai`.